**Server-side fallback: platforms and models supported**

Server-side fallback is the Messages API feature, enabled by a beta header, that automatically retries a request on another model after a safety classifier blocks it. As of a Claude Cookbook guide published June 9, 2026, it was supported on two platforms: the Claude API and Claude Platform on AWS. It covered a single model pair at that date, from Claude Fable 5 to Opus 4.8. Anthropic said that it expected to expand this.